**The `tools` argument of `anthropic_beta_agent`**

`tools` is the argument of the Terraform provider's `anthropic_beta_agent` resource that holds an MCP toolset for Claude Managed Agents (beta). The toolset, which selects tools from a Model Context Protocol server, is written as an object under the key `mcp_toolset`, containing `mcp_server_name`, and optionally `default_config` and `configs`. This HCL enables `get_issue` alone:

```hcl
tools = [
  {
    mcp_toolset = {
      mcp_server_name = "github"
      default_config  = { enabled = false }
      configs = [
        { name = "get_issue", enabled = true },
      ]
    }
  },
]
```